Among the checks in the Claude Cookbooks `model-check` command, stored at `.claude/commands/model-check.md` in anthropics/claude-cookbooks, the third reads: "Flag any internal/non-public model names". Claude runs it on the changed files listed for review in a pull request. If one of those files contains a model name that is internal or not public, Claude calls it out in its findings.